"Ability to disable commit signing" was a planned feature in the Claude Code GitHub Action roadmap to `v1.0`. It described an option to turn off GPG signing for environments where signing is not required. With the option in place, Claude would be able to use normal `git` bash commands for committing. The roadmap added that this "will likely become the default behavior once added".